**Looking for the failure text in the wrong place**

Kwame's data-cleaning agent hits its turn limit, and his failure report prints `None`. On another day an API error occurs, and the list of error strings he switched to is missing too.

The Python Agent SDK's `ResultMessage` fills different fields depending on `subtype`. Two fields are populated only on `subtype="success"`: `result`, the text of the final assistant message, and `api_error_status`, the HTTP status code of the API error that ended the turn (`None` if there wasn't one). The `errors` field works the other way around. It holds loop-level error strings such as the max-turns message and is populated only on the `error_*` subtypes, where `result` is `None`. His report needs both paths.

```python
def failure_detail(msg):  # msg is a ResultMessage with is_error=True
    if msg.subtype == "success":
        return msg.result, msg.api_error_status
    return msg.errors
```